Allowlisting, in the Claude Messages API's beta MCP connector, means turning off a Model Context Protocol (MCP) server's tools as a group and then turning chosen ones back on by name. It takes two steps in the `mcp_toolset`: put `enabled: false` in `default_config`, then give each wanted tool `enabled: true` in `configs`. With this toolset, `search_events` and `create_event` are the only enabled tools:

```json
{
  "type": "mcp_toolset",
  "mcp_server_name": "google-calendar-mcp",
  "default_config": {
    "enabled": false
  },
  "configs": {
    "search_events": {
      "enabled": true
    },
    "create_event": {
      "enabled": true
    }
  }
}
```